# Worked Example: Preparing a Deal for the Investment Committee with Claude

This illustration follows a hypothetical deal team through tasks that Anthropic describes in its guide "The AI investment firm." The order is one possible arrangement.

**Building the model.** The team has a confidential information memorandum (CIM) and a data room for a target company. It asks Claude for a leveraged-buyout model built from those materials. Credit models and cap tables are the other two outputs the guide says deal teams can request from CIMs and data rooms.

**Looking through internal documents.** An associate uses a connector, a link through which Claude pulls data, that each person signs in to individually. Such a connector applies the associate's existing permissions. Claude therefore reaches only the documents this associate has access to.

**Answering an open question.** The team still needs to size the target's market. For open questions of this kind, and for others such as assessing a founding team, the guide describes an agent that works in three stages. It splits the question into subquestions, looks for evidence in independent sources, and returns either a cited report or a diligence checklist with findings.

**Testing the thesis.** With the investment-committee meeting approaching, the team has Claude follow a red-team skill. Under that skill Claude argues the bear case, the case against the investment, directed at the team's own thesis. The guide describes the same exercise as available before a pitch.